Before letting an automated reviewer near his team's pull requests, an infrastructure engineer asks what such a reviewer should be permitted to run. He finds a worked example in the `notebook-review` command of Anthropic's anthropics/claude-cookbooks repository, which has Claude review Jupyter notebooks and Python scripts. The command sets its permitted tools in `allowed-tools`, a field in the frontmatter, the metadata block at the top of `.claude/commands/notebook-review.md`:

```yaml
allowed-tools: Bash(gh pr comment:*),Bash(gh pr diff:*),Bash(gh pr view:*),Bash(echo:*),Read,Glob,Grep,WebFetch
```

The list has eight entries. Four are shell command patterns: `Bash(gh pr comment:*)`, `Bash(gh pr diff:*)`, `Bash(gh pr view:*)` and `Bash(echo:*)`. The other four are the tools `Read`, `Glob`, `Grep` and `WebFetch`. The first pattern covers `gh pr comment`, the command that Claude is told to use when posting the review on the pull request.